On Monday morning, an office manager at a veterinary clinic finds that an automation she set up has stopped working. She has little appetite for searching help pages or posting a question online and waiting for a stranger to reply.

If her automation runs on n8n, the AI Workflow Builder gives her another route. It is a chat interface powered by Claude that creates workflows, and the same interface helps users debug them. According to the Claude customer case study on n8n, when a workflow breaks, users can describe the problem and get help fixing it, rather than relying purely on documentation or community forums. The conversation happens inside n8n, where the builder has context about what is happening in the workflow. The case study says this context makes errors more diagnosable and suggestions more relevant.